A nightly job that Aisha maintains rebuilds developer environments and registers the team's Claude Code plugin source each time. She worries that the second run will fail because the source is already there, and she also wants a mistyped address to stop the job.

`claude plugin marketplace add` behaves the way she needs in both cases. Suppose the job runs this command to add the marketplace, the place plugins are installed from:

```bash
claude plugin marketplace add your-org/your-marketplace --scope project
```

When the marketplace is already on disk, a repeat prints `Marketplace 'your-marketplace' already on disk — declared in project settings` and exits `0`, so the job carries on. When the source isn't in a recognized form, the command prints `Invalid marketplace source format. Try: owner/repo, https://..., or ./path` and exits `1`, which her script can treat as a failure.